Noticing that paging values look a lot like record IDs, a developer at a greenhouse-automation company writes a regular expression to validate them and a helper that builds new ones to jump ahead in the organization's Claude events.

Both pieces of code should go. Compliance API pagination values are opaque strings, meaning the client is not supposed to read anything into their contents. That covers the cursors returned as `first_id` and `last_id` and the page tokens returned as `next_page`. Their internal format is not stable, and code that parses them will break without notice.

The supported handling is to store the string as received and pass it back unchanged. On the Activity Feed, `last_id` goes into `after_id` and `first_id` goes into `before_id`. On page-token endpoints such as projects or users, `next_page` goes into `page`.